To fill in the Protected Resource Metadata for a new Model Context Protocol (MCP) server, Viktor, a DevOps engineer, copies the whole `scopes_supported` list from his company's Authorization Server metadata. The copied list includes `offline_access`, the scope clients use to ask explicitly for refresh tokens.

That entry should come out. Under SEP-2207, an MCP proposal created on 2026-02-04, MCP servers SHOULD NOT include `offline_access` in `scopes_supported` in their Protected Resource Metadata. It is not a resource-specific scope; it is a concern between the client and the Authorization Server. The two documents share a field name but differ here: clients look for `offline_access` in the Authorization Server's `scopes_supported`, while Viktor's resource metadata should leave it out. Since SEP-2207 is preserved as a historical record, he should confirm against the current MCP specification.